When one customer can hold several accounts with your service, each account needs an identifier like `acme-prod`, and the customer sets it as `aud_tenant` for their workload authorization grants, the beta JWTs that identify agents in Claude Managed Agents. The same once-per-customer setup covers telling them the scopes to ask for. It also covers offering control over agent permissions, whether through a single policy across every agent or through limits by workspace or agent ID.